**The fast request was accepted, but its fallback fails on Google managed Claude**

Consider a refused fast mode request that is retried on another model at standard speed and comes back with a 400 error. On Claude Models on Google Cloud (Google managed), check the betas being sent. The SDK's client-side fallback middleware repeats the original request's fast mode beta on its retry, and a hand-written retry can copy it too. That platform rejects standard-speed requests that include `fast-mode-2026-02-01`, so don't send it. Fast mode there has no need for it.